Halfway through a conversation, a bicycle-shop repair chat starts failing. The first requests to Claude Fable 5.2 succeed, and a later one is rejected. The logs show that the app added a parts-ordering tool just before the failure.

Claude Fable 5.2 uses preserved thinking, so the history carries thinking blocks from earlier turns. Three kinds of change between requests make those blocks invalid:

- changing the system prompt
- changing the tools
- changing an earlier message

The thinking blocks that come after the changed point in the history are the ones that become invalid. By default, the Messages API rejects such a request, while the Message Batches API drops those blocks.

The shop's new tool is the second kind of change. The developer should make tool and system prompt changes in new conversations only, and put any mid-conversation instruction in the newest turn.